Handing work from one agent to another is one reason sandbox code calls the Claude API. Before replacing such a call in a Claude Managed Agents (beta) `limited` sandbox, ask whether the agents can safely use the same sandbox, files and vault credentials, and whether they can run in the organization that runs the session. If both answers are yes, multiagent orchestration is an option. Otherwise a different migration route is needed, such as making the call from your own servers.